**Q: I'm building a mod for Claude Code and want a scrolling pane and a clickable card with an image. Is any of that supported?**

Both arrived in Claude Code 2.1.337 (December 4, 2026), which added several features for mods:

- `overflowY="scroll"` for a mod's pane
- picture cards: in the terminal, a `Button` can hold `Box` and `Image` elements as one control
- unbound chords in `ui.key`
- a spinner for a running `Progress`
- clickable file paths in a mod's Markdown

For the scrolling pane, use `overflowY="scroll"`. For the card, put the `Box` and `Image` elements inside a `Button` so that they behave as a single control. Picture cards were added for the terminal specifically.